Every Monday, an event coordinator retypes the same background for his AI assistant: what was decided last month, which jobs are finished and how his agency handles vendors. He would like the assistant to get this from the tools where it is already recorded.

Anthropic's answer is Integrations, announced on May 1, 2025 as a way to connect apps and tools to Claude. According to Anthropic, once a user connects their tools, Claude gains deep context about their work, understanding project histories, task statuses and organizational knowledge. Anthropic also says that Claude can then take actions across every surface, so the connection goes beyond reading. The company describes the result as a more informed collaborator that helps carry out complex projects in one place. The coordinator's step is to connect the tools that hold his records.